**Q: I read that Claude's web fetch tool is "eligible for zero data retention." Does that hold without exceptions?**

No, it comes with several. The web fetch tool is available on every Claude model and is eligible for zero data retention (ZDR), but restrictions apply to Covered Models. Website publishers might also retain request data, such as fetched URLs and request metadata, under their own policies.

The tool version matters too. `web_fetch_20260209` and later versions use dynamic filtering, where Claude writes and runs code to filter fetched content before it reaches the context window. For that reason they are not eligible for Legacy ZDR or EFS ZDR by default. To turn dynamic filtering off, set `"allowed_callers": ["direct"]` on the tool:

```json
{"type": "web_fetch_20260318", "name": "web_fetch", "allowed_callers": ["direct"]}
```